**Where the conversation summary gets made after upgrading to 2026-10-21**

A tool runner conversation can be summarized in two places: by an extra request that the client sends, or inside the Claude API. Developers who move the TypeScript or Ruby SDK to API version `2026-10-21` lose the first approach, because the tool runner no longer offers it. What remains is summarization inside the API, with no separate client request, and that feature is called server-side compaction. Code in either language that relied on client-side compaction should switch to it.